How does a board-game café's rules helper get Claude to summarize a rulebook that its PHP code has just uploaded? The developer holds the `$file` object returned by `$client->files->upload()` but has no idea where it goes in the request.

With the Files API and the Anthropic PHP SDK (0.43.0 or later, no beta header), the upload enters a message as a `document` content block whose source has the type `file`. The instruction travels next to it as a `text` block in the same user turn.

```php
$message = $client->messages->create(
    model: 'claude-opus-5-6',
    maxTokens: 1024,
    messages: [['role' => 'user', 'content' => [
        ['type' => 'document', 'source' => ['type' => 'file', 'fileID' => $file->id]],
        ['type' => 'text', 'text' => 'Summarize this document.'],
    ]]],
);
```

Spelling matters in the source array: the key is `fileID`, with a capital I and D. If the rulebook was uploaded with an expiry that has passed, the message fails.